**I'm building a little dashboard on the TypeScript Agent SDK and was about to write regexes over the `/context` output to pull out token numbers. Is there a nicer way?**

Skip the regexes, because the report is available as structured data. The `SDKAssistantMessage` that delivers a `/context` result carries a `context_usage` property, and its type is `SDKContextUsage`, the structured form of the same `/context` report. You can read values such as `total_tokens` and `percentage` from it directly. Check your package version first: the `SDKContextUsage` type is exported by Agent SDK v0.3.232 and later.